**My nightly job asks for Claude Academy enrollments changed after a cutoff, yet a few results are older than the cutoff. Is my filter wrong?**

Probably not. On the List Academy Enrollments endpoint (Claude Enterprise organizations only), `updated_at[gt]` and `updated_at[gte]` also return enrollments updated slightly before the timestamp you give, so successive runs can overlap. If the job needs an exact boundary, compare each item's `updated_at` yourself.

There are four filters: `updated_at[gt]`, `updated_at[gte]`, `updated_at[lt]` and `updated_at[lte]`. Each takes an RFC 3339 timestamp, and they can be combined. Set `order_by=updated_at` along with them.

```bash
curl -G https://api.anthropic.com/v1/organizations/academy/enrollments \
    --data-urlencode 'order_by=updated_at' \
    --data-urlencode 'updated_at[gte]=2026-12-03T00:00:00Z' \
    --data-urlencode 'updated_at[lt]=2026-12-09T00:00:00Z' \
    -H 'anthropic-version: 2026-10-21' \
    -H "Authorization: Bearer $ANTHROPIC_API_KEY"
```